# Questions from a team adding Claude Tag to an existing Terraform setup

A platform team already uses the Anthropic Terraform provider for its Claude Console organization and now wants to manage Claude Tag, which has settings for Slack channels and workspaces.

**Can any organization do this?**
No. The Claude Tag API is in beta, and only Claude Enterprise organizations have access to it.

**Do we have to pass the beta header?**
The provider sends `experimental-claude-tag-2026-10-21` itself. The API's setting values, rate limits and error codes still govern what Terraform does.

**Can we reuse our current provider block?**
A Claude Console organization and a Claude Enterprise organization are separate. Managing both calls for the provider's multiple identities feature, with one provider block per organization.

**What goes in the new block?**
Put the Enterprise organization's ID in `organization_id`. To find it, make that organization active in claude.ai, open **Settings > Account**, and copy **Organization ID**.

```hcl
provider "anthropic" {
  organization_id = "<Claude Enterprise organization ID>"
}
```

The provider also needs an Enterprise Admin API key for that organization. If the key belongs to a different one, a check called the organization pin stops the provider.

**Will our `anthropic_workspace` resources cover Slack workspaces?**
They won't, because that resource manages a Claude Platform workspace and has no connection to Claude Tag. Claude Tag has three resources of its own:

- `anthropic_beta_claude_tag_slack_workspace` holds a Slack workspace's settings and takes the `slws_` Claude Tag ID in `id`.
- `anthropic_beta_claude_tag_slack_channel` handles a channel's setup, settings and removal, and takes Slack's own workspace and channel IDs in `slack`.
- `anthropic_beta_claude_tag_bundle_target` manages a Bundle target, which attaches a Bundle to a channel or workspace.

**Can Terraform do the whole rollout?**
Two steps have no resource: connecting a workspace and creating a Bundle. Both can be done in claude.ai.